**Taking a participant's video off the page (Zoom Video SDK for Web)**

Clearing a participant's video out of the DOM in a browser app built on the Zoom Video SDK means handling two possible return shapes: one element, or several elements in an array. The partner-built Zoom plugin's Video SDK Web reference branches on `Array.isArray` and calls `.remove()` in both cases. The method that produces this value is the media stream's `detachVideo`, which takes the participant's user ID and is awaited.

```javascript
const elements = await stream.detachVideo(userId);
if (Array.isArray(elements)) {
  elements.forEach(e => e.remove());
} else {
  elements.remove();
}
```